An administrator at an engineering consultancy is moving Claude for M365 from a third-party platform setup to management in the Enterprise Admin Console. Before announcing the date, she needs to tell staff which chats come along.

After a member connects, conversations made through that same connection move to the member's Claude account the next time the add-in loads. Those tied to a Microsoft account wait until Office confirms that account. Conversations made through any other connection do not move: they stop appearing in the list and remain on disk. Outlook needs its own warning in her announcement. The member steps ask people to sign out first, and signing out deletes all Outlook conversations in the same storage. Staff should therefore expect their Outlook chats to be gone after following the steps.